Fetching a single memory from a Claude Managed Agents memory store (public beta) returns its text with no extra argument, yet listing the same store leaves the text out. Different defaults explain the gap: a retrieve uses the full view, and a list uses the basic, metadata-only one. Python code that wants every file's `content` from `client.beta.memory_stores.memories.list` has to ask for it with `view="full"`, while `client.beta.memory_stores.memories.retrieve` already behaves that way. The setting in question is the `view` parameter, which is mostly relevant to list endpoints.